**Labels for Claude's thinking appear in a chat window but not in a background job**

A team runs the same Claude API settings in two places: a chat window that streams, and a nightly job that does not. The chat window labels some of Claude's thinking blocks, while the nightly job never gets a label. Both results are expected. Only streaming requests receive these labels, and even in a stream they cover some blocks and skip others. The labels are thinking titles, which are in beta and are requested by setting `display` to `"titles"` within `thinking`.